**Q: How would I get new hires from our HR system into Zoom automatically? Does the Zoom plugin show a pattern?**

The Zoom plugin's guide "Backend Automation with Server-to-Server OAuth," in anthropics/knowledge-work-plugins, has a user provisioning example for this. A daily cron job, scheduled with `'0 0 * * *'`, gets an access token from `getZoomToken()`, fetches new users from the HR system with `getNewUsersFromHR()`, and creates each one with a POST to `https://api.zoom.us/v2/users`:

```javascript
await axios.post(
  'https://api.zoom.us/v2/users',
  {
    action: 'create',
    user_info: {
      email: user.email,
      type: 1,
      first_name: user.firstName,
      last_name: user.lastName
    }
  },
  {
    headers: { Authorization: `Bearer ${token}` }
  }
);
```

The body pairs `action: 'create'` with a `user_info` object, and the request authenticates with a Bearer token. One request is sent per user, inside a loop.